**Slash commands in Claude Code are something only I can trigger by typing, right? Claude can't call them?**

Claude gained a way to call them in Claude Code 1.0.123, released on September 23, 2025. That version added the SlashCommand tool, which enabled Claude to invoke your slash commands. The release linked to https://code.claude.com/docs/en/slash-commands#SlashCommand-tool for details. A debugging change shipped alongside it: logging from the `--debug` flag was migrated to a file, so that it could be tailed and filtered easily. Version 1.0.123 also enhanced environment snapshot logging for the BashTool.